**Why drafting a long doc uses more of your Claude limit**

Asking Claude to write a lengthy document that pulls from several sources takes a bigger share of your plan's usage limit than sending an ordinary message. Bigger requests consume more in general, and a long multi-source draft is one example. The work is counted against the same plan limits as anything else you do with Claude, and that includes the documents Claude writes in Claude Docs.